A website builder on Claude Platform attaches a user profile to some of the messages it sends. Its developer notices a pattern: flagged messages sent without a profile open normally, while several sent with one return 404 even after days of retries.

On Claude Platform, two profile-related causes can explain a lasting 404 on a Safety Cases API message read, which is a request to read a flagged message. One is that the message was sent with a user profile and your credential can't read such messages. The other is that the `anthropic-user-profile-id` header doesn't match the message.

The developer should compare that header's value with the message being read, and check whether the credential can read messages sent with a profile. Expiry, lost flagged status, or absence from all Safety Cases remain possible causes as well.